# Runbook: Preparing a Build Agent for a Go Service That Calls Claude

Follow these steps when a new build machine or container image has to compile and run a service that uses the Anthropic Go SDK, the library that gives Go applications access to the Claude API.

**Step 1: Check the toolchain.** Run `go version` on the agent. The SDK requires Go 1.25 or later, so upgrade an image with an older toolchain before going further.

**Step 2: Fetch the module.** The module path carries a `/v2` suffix:

```bash
go get github.com/anthropics/anthropic-sdk-go/v2
```

Source files import that same path, and the package is referenced as `anthropic`. Functional options, which are values passed to a constructor to configure it, live in the `option` subpackage:

```go
import (
	"github.com/anthropics/anthropic-sdk-go/v2" // imported as anthropic
	"github.com/anthropics/anthropic-sdk-go/v2/option"
)
```

**Step 3: Supply a credential.** A client created with `anthropic.NewClient()` and no arguments looks up `ANTHROPIC_API_KEY` in the environment, so exporting that variable on the agent is enough. A service that obtains its key some other way can hand it over in code:

```go
client := anthropic.NewClient(
	option.WithAPIKey("my-anthropic-api-key"),
)
```

Workload Identity Federation is also among the authentication options for the Go SDK, so record which option the service uses.

**Step 4: Identify the kind of key.** Ask whoever issued the key whether it is a personal or service account key scoped to the organization. For such a key, requests must carry the workspace ID in the `anthropic-workspace-id` header. Note the workspace ID next to the key in the service's deployment configuration.